The nothing-readable behavior of the thinking `display` field on the Claude API is the one to pick when the goal is to get the final text sooner from a model that thinks first. Its effect is narrow. The thinking is not shortened and runs in full as before. What can change is when the text that follows the thinking begins, which may be earlier than with a setting that streams readable content.